Suppose Anthropic approved customer-owned storage for some of your workspaces rather than your whole organization, and you attach a bucket to a workspace outside that set. The Admin API returns a 400 and changes nothing. Confirm that an Organization Admin accepted the Enterprise Frontier Safeguards (EFS, beta) and Enterprise Data Controls terms, have your Anthropic account team get the workspace approved, and resend. A fresh approval may not have reached the API yet, so retry once it's granted and contact the team if refusals continue. The External Storage error's `error.details.error_code` is `grant_required`.